**Could someone show me a working curl command that makes the default Claude Code managed settings block reading our `.env` file?**

This call sets the RBAC group default Claude Code managed settings with a deny rule for reading `./.env`:

```bash
curl https://api.anthropic.com/v1/organizations/claude_code/managed_settings/rbac_group_default \
    -H 'Content-Type: application/json' \
    -H 'anthropic-version: 2026-10-21' \
    -H 'anthropic-beta: ce-claude-code-managed-settings-2026-10-06' \
    -H "Authorization: Bearer $ANTHROPIC_API_KEY" \
    -d '{"settings": {"permissions": {"deny": ["Read(./.env)"]}}}'
```

Set `$ANTHROPIC_API_KEY` to an organization-level Admin API key with the `write:claude_code_managed_settings` scope. Be aware that `settings` replaces any stored document, so add your other settings to the body if you want to keep them. The API is in beta and works for Claude Enterprise organizations only.